**I want to repeat the Cookbook's temperature sweep for the ticket classifier, but on Claude Haiku 5.5. I just swap the model name in the Promptfoo config, right?**

No, the sweep itself no longer applies. The Promptfoo configuration and `data/results.csv` checked in with the Claude Cookbook guide "Classification with Claude" were recorded with `claude-haiku-4-5` at five settings of `temperature`, the sampling randomness parameter: 0.0, 0.2, 0.4, 0.6 and 0.8. Current Claude models do not accept `temperature`, so that axis belongs only to the recorded run.

To re-run the evaluation on Claude Haiku 5.5 (`claude-haiku-5-5`), drop the temperature lines from the configuration and compare models instead. Promptfoo, an open-source LLM evaluation toolkit, handles testing across those configurations.